**`reach: "privileged"` from declared components**

In the Plugins API, `privileged` is one value of a Plugin version's `reach` classification. It applies when the version is not `remote` (no MCP server, CLI or equivalent) but declares a hook, a monitor, a language server, settings, or a Claude Code workflow. Hooks of every type qualify, even one that posts to a URL. Any file in a `workflows/` folder at the Plugin's root counts as a workflow. The API is for Claude Enterprise organizations, excluding Claude Console organizations and those with HIPAA readiness enabled.